Billing and usage on Claude Fable 5, 5.1, and 5.2 and Claude Mythos 5, 5.1, and 5.2 follow the counts of the tokenizer introduced with Claude Opus 4.7. Token counts taken on a model before Claude Opus 4.7 should therefore not be reused to predict costs or context window fit after a migration. Recount each prompt with the token counting endpoint and the target model ID, as in this Anthropic Python SDK call:

```python
import anthropic

client = anthropic.Anthropic()
response = client.messages.count_tokens(
    model="claude-fable-5-2",
    messages=[{"role": "user", "content": "Hello, Claude"}],
)
print(response.json())
```